A crypto fund accountant wants to report a problem in the TRES Finance plugin for Claude Code but remembers only that it involved reconciling transactions. The known-skills table in the plugin's feedback skill, `tres-request-skill-update`, lists these transaction and reconciliation skills:

- `tres-asc845-swap-reprice-skill`: ASC 845 swap repricing to zero clearing account residuals
- `tres-explorer-tx-to-ledger`: add an explorer transaction to the TRES ledger
- `tres-tx-story`: transaction flow diagram and explanation
- `tres-recon-gaps`: reconciliation gap resolution
- `tres-asset-balance-validation`: balance validation against DeBank
- `tres-invoice-bill-matching`: match transactions to ERP invoices and bills
- `tres-cost-basis`: cost basis calculation, strategy, issues, reevaluations and exports
- `tres-rollup-rules`: sub-transaction rollup rules, which aggregate transactions

If the trouble was a reconciliation gap, the skill to name is `tres-recon-gaps`.